Test case generation and output comparison, two features of the Anthropic Console, were available to all Console users according to Anthropic's July 9, 2024 announcement. Test case generation has Claude create inputs for testing a prompt, and output comparison shows the outputs of two or more prompts side by side. Anthropic pointed readers to its docs to learn more about generating and evaluating prompts with Claude.